**Best setup for heavy image and video analysis with Claude Fable 5.1?**

*Infrastructure isn't a constraint for us. We want the strongest results on complicated visual material.*

Run Claude Fable 5.1 as an agent and give it access to a container. Put the raw images or videos in that container, and install basic image-processing libraries there, with PIL and OpenCV as examples. This arrangement delivers the full vision benefit because it supports how Claude Fable 5.1 does its best work on complex inputs like dense charts: it analyzes what it sees, crops into regions, and checks visually, repeating those steps as needed.